**Q: In Vertiso Memory, `recall` and `search` are just two names for the same lookup, right?**

No, they return different things. Vertiso Memory, a memory plugin in the Claude marketplace, exposes what its listing calls a small, composable toolset over MCP, the interface through which a client connects to its server. Both tools use hybrid retrieval, but `recall` performs hybrid search with synthesized answers, while `search` performs a ranked hybrid record lookup. One gives a composed answer and the other gives ranked records. Two more tools round out this core group: `remember` captures a durable fact, and `get_memory` inspects specific memories.